Breaking a PDF apart so that every page becomes its own document calls for a fresh writer on each pass through the pages, holding that single page. An index from `enumerate` supplies the number in each file name, as in `page_{i+1}.pdf`. The library that does this in the `pdf` skill of the research-agent demo in anthropics/claude-agent-sdk-demos is pypdf, through `PdfReader` and `PdfWriter`.

```python
reader = PdfReader("input.pdf")
for i, page in enumerate(reader.pages):
    writer = PdfWriter()
    writer.add_page(page)
    with open(f"page_{i+1}.pdf", "wb") as output:
        writer.write(output)
```